Four channel tools, three automation tools and `type_auth_status` appear together on one Claude marketplace listing, alongside a larger set of app tools named `type_apps_*`. The channel group consists of `type_channels_archive`, `type_channels_create`, `type_channels_list` and `type_channels_merge`. For automations, the names are `type_automations_history`, `type_automations_status` and `type_automations_test`. The listing belongs to the Type plugin, which connects Claude to a shared workspace where work is kept in Spaces and Channels.